Marcus clones a colleague's repository and opens it in Claude Code. The project's `.mcp.json` declares an MCP server with a shell command that builds authentication headers. Marcus has `ANTHROPIC_API_KEY` exported in his shell and wonders whether a command he never wrote can see it.

The command is a `headersHelper`, which Claude Code runs at connection time to generate headers for the server. When a repository or plugin supplies the helper, Claude Code treats it as a command the user didn't write and runs it without the credential variables from the environment, `ANTHROPIC_API_KEY` among them.

Where the server is configured decides whether the removal applies. It covers a server in a project `.mcp.json`, a server in a plugin, and a server declared inline in an agent file from the project or from an `--add-dir` directory. Marcus's case is the first of these, so he needs no extra setting.